A high school teacher on a paid Claude plan wants to hand over the job of building a unit's worksheets, but he can't find where to begin on his iPhone. He is looking for Claude Cowork, which shares one home with chat on desktop, web, and mobile. In the message box, he selects "Cowork" in the bottom left corner and describes the task. Selecting "Chat" returns him to a regular conversation.

The message box is in the "Home" tab at claude.ai, in the Claude Desktop app, and in Claude for iOS or Claude for Android. If the Cowork option is missing in the desktop or mobile app, he should update to the latest version. The exception is the new Claude experience, which combines chat and Cowork and has no "Cowork" option; there he describes the task in any conversation.